BlackLine lists "Unify financial data" among its capabilities on the Claude Marketplace. According to that listing, the platform connects financial information across ERPs (enterprise resource planning systems), applications and other systems. BlackLine gives the purpose of this connection as establishing a consistent foundation on which AI-powered financial operations can run.